# Anchoring a Social Studies Lesson to the Right Standards

Anthropic's GitHub repository anthropics/k12-teacher-skills contains a skill named `k12-lesson-differentiation`, which adapts an existing lesson into versions for students below, at and above proficiency level. When the subject is social studies, the skill loads `references/social_studies.md`, the file that holds its differentiation pedagogy for that subject.

The file starts from the premise that social studies standards are state-specific. If a teacher names a state, or one was established earlier in the conversation, Claude is instructed to treat that state's framework as the primary reference for content scope. The examples given are the California HSS Framework, the Texas TEKS and the New York Passport to Social Studies. When no state has been named and none can be inferred, the instruction is to ask.

The C3 Framework gets a narrower role. The file describes it as an inquiry design framework, not a standards document. C3 supplies principles of instructional design: the inquiry arc, sourcing, argumentation and civic action. State standards decide what students must know and be able to do. Even when a teacher cites C3 directly, Claude is told to shape the lesson's tasks around the C3 inquiry arc while tying content scope to the state standard.

The grounding step itself, Step 2 (Ground in standards), depends on whether the Learning Commons Knowledge Graph is connected. That connector gives Claude access to academic standards across all 50 states. With the connection in place, the skill directs Claude to the Social Studies section of `references/learning-commons-kg.md`. Without it, Claude is to work from best knowledge and add the disclaimer footer to the teacher plan.